**`OpenTelemetryOptions` versus `OpenTelemetryRequestOptions` (Anthropic Java SDK)**

`OpenTelemetryOptions` holds client-wide OpenTelemetry settings in the Anthropic Java SDK, such as the tracer provider and the content mode, and goes on the client builder. `OpenTelemetryRequestOptions` holds the conversation ID for one call and goes inside `RequestOptions`. Each is passed to a method named `openTelemetry(...)`, one on each builder.

```java
var envOptions = OpenTelemetryOptions.fromEnv();
var client = AnthropicOkHttpClient.builder()
    .fromEnv()
    .openTelemetry(envOptions.toBuilder().tracerProvider(tracerProvider).build())
    .build();

var message = client.messages().create(params, RequestOptions.builder()
    .openTelemetry(OpenTelemetryRequestOptions.builder().conversationId("conv_42").build())
    .build());
```